**Q: A few of our engineers run really expensive Claude Code sessions on Google Cloud, and my instinct is to clamp down on them hard. That's where the waste is, isn't it?**

Anthropic's October 27, 2026 article on Claude Code costs on Google Cloud argues otherwise. It recommends guiding developers with guardrails rather than restricting them with arbitrary caps, because high-cost sessions are often high value and generally come from power users who try new workflows and get a lot of work done. The article says waste tends to sit in the long middle of heavy spenders. Its examples are someone using Fable for a daily routine that Sonnet can easily handle, and a forgotten scheduled task that keeps running automatically.